Hostname is the routing key in an MCP tunnel on Claude Platform, a feature in research preview. If two private MCP servers sit behind one tunnel, each has its own subdomain under the tunnel domain, and Anthropic's proxy container tells their requests apart by the hostname they are addressed to. A server reached this way is called an upstream MCP server, and you may also see it described as a routed or tunneled MCP server.